**"Always allow actions on this site"**

"Always allow actions on this site" is a permission option in Claude in Chrome, available on paid plans, that grants ongoing permission for one website. Claude can then take multiple actions there without asking each time. Use it only for sites you completely trust, because Claude may take unintended actions across the website once it has this permission. Claude still asks before downloading a file, entering potentially sensitive information into a page, or granting authorizations.